**Two complaints from beta testers of my Claude Fable 5.1 app: it forgets agreed requirements after we condense the chat, and it misreads small labels on charts. Fixable?**

Both have a known approach. The first concerns client-side compaction, where your application has the model summarize the conversation so far. If those summaries from Claude Fable 5.1 drop constraints, decisions, or exact details, tell the model explicitly what the summary must preserve, such as the requirements your testers agreed on.

The second is a vision issue. When Claude Fable 5.1's answers about charts and other dense images miss detail, give it tools to crop and zoom, so it can look closely at the part of the image that holds the label.